Where does the check of each tunnel happen if a host may have been breached? On a Claude Enterprise research preview MCP tunnel that shows a **Beta token** or says "Use connect tokens for this tunnel", it happens inside the procedure for responding to a compromised MCP tunnel. A possibly exposed cluster or Owner's account leads to that same procedure. Before starting it, an Owner revokes all active Tunnels API keys using **Manage keys** under **Tunnels API** on the **Tunnels** page.